**I'm pretty new to git and just ran `/commit` from Anthropic's Commit Commands Plugin, but it came out empty. Did I break something?**

The plugin's troubleshooting guide traces an empty commit from `/commit` to one issue: there are no changes to commit. The command builds its commit and message from your staged and unstaged changes, so it needs at least one kind to exist. The suggested fix is to make sure you have staged or unstaged changes, and to verify that by running:

```bash
git status
```

If the output lists no changes, `/commit` has nothing to work with. Edit your files first, confirm with `git status` that the changes show up, and then run the command.